Getting a typed Java object back from the Claude API takes two steps with the Anthropic Java SDK: construct the request object, then pass it to the client method it belongs to. Once the reply arrives, the SDK turns it into a Java class instance. To receive a `Message`, for example, an application calls `client.messages().create(...)`, and the argument it supplies is a `MessageCreateParams`, one of the SDK's `Params` classes.

```java
MessageCreateParams params = MessageCreateParams.builder()
    .maxTokens(1024L)
    .addUserMessage("Hello, Claude")
    .model(Model.CLAUDE_OPUS_5_6)
    .build();

Message message = client.messages().create(params);
```